**The "Duplicate type member" error in the Ruby SDK's `*.rbi` files**

A "Duplicate type member" error on each generic type in `*.rbi` files is spurious when you edit the anthropics/anthropic-sdk-ruby library directly. It has the same cause as go to definition sometimes landing in the wrong place: the project keeps `*.rb` and `*.rbi` files together. Applications that only use the Anthropic SDK for Ruby as a dependency should not otherwise see either problem. The repository's CONTRIBUTING.md lists both as caveats of Sorbet, which it says should mostly work out of the box.